Amara runs a service where each incoming job targets a different customer repository. She'd like a Claude Code process already running before she knows which folder the next job needs. Her code uses Claude's TypeScript Agent SDK.

The `prewarm()` function returns a `SpareProcess`: a started Claude Code process that isn't bound to a session yet and can be claimed once. It is alpha and requires TypeScript Agent SDK v0.3.282 or later.

```typescript
interface SpareProcess extends AsyncDisposable {
  claim(params: {
    prompt: string | AsyncIterable<SDKUserMessage>;
    options: ClaimOptions;
  }): Query;
  readonly claimed: Promise<{ cwd: string; sessionId: string; parkedMs?: number; sdkMcpSettled: boolean }>;
  readonly exited: Promise<void>;
  close(): void;
}
```

When a job arrives, Amara calls `claim()` with that job's working directory. `claimed` tells her whether Claude Code accepted the claim, `exited` settles when the process ends, and `close()` terminates it. Each spare serves one claim only.